The lead nurture template in the email-sequence skill, part of Anthropic's Marketing plugin, runs 4-6 emails over 3-4 weeks. It begins with value-first educational content and moves to pain point identification, solution positioning with proof, and social proof and results. It then makes two asks: a soft call to action (CTA) such as a trial, demo or resource, and finally a direct CTA to buy, book or sign up. The skill treats it as a starting framework to adapt to the goal and audience.